`handle_item` checks the type of a Claude Managed Agents self-hosted work item on its own and skips anything that isn't a session. Code that dispatches containers itself has to add the test. In a Python loop over `client.beta.environments.work.poller()`, place it before the container launch:

```python
if work.data.type != "session":
    continue
```